An administrator looking for a Claude Desktop setting that requires a full VM (virtual machine) sandbox will find that the key for it is deprecated. The deprecation was recorded in Claude Desktop's configuration changelog under v1.3036.0, dated 2026-04-16, the same entry that listed the baseline managed keys. The deprecated key is named `requireCoworkFullVmSandbox`.